**Q: My theory is that the Claude app fails because it picks the wrong tool. Fixing that touches the system prompt and two tool descriptions. One round or three?**

A: One round. In eval hill-climbing (change the app, re-run a fixed eval, repeat), "one idea per round" counts hypotheses about why cases fail, not files or edit locations. Your three edits serve a single hypothesis, so they belong together. What you should avoid is adding an unrelated edit, such as a tone adjustment, to the same round. With unrelated edits stacked, a gain can't be credited to the part that earned it, and after a loss you won't know which part to revert.